The SAP CAP MCP Server, as listed in the Claude marketplace on claude.com, offers two tools:

- `search_model`
- `search_docs`

CAP stands for SAP Cloud Application Programming Model, and the server is meant for AI-assisted development of CAP projects. Its description says that it enables searching CDS models and CAP documentation. No other tools appear on the listing.